During a trial of a concert ticket helper, Claude reaches three screens in a row: a cookie banner, a terms of service checkbox and a "Pay now" button. The developer's loop currently executes every requested click immediately.

These are the moments to stop and ask a person. A recommended precaution for Claude Platform's computer use tool is to have a human confirm decisions that might have meaningful real-world consequences, along with any task that requires affirmative consent. Accepting cookies, completing financial transactions and agreeing to terms of service are all named examples.

Computer use is a client toolset, which means the ticket helper's own code runs each call. With `computer_toolset_20260801`, the application receives a `tool_use` block such as `left_click` before anything happens on screen, so it can hold that action, show the buyer what is pending, and run it only after approval.